Owner-only access is the starting point for a document review spreadsheet created in Google Sheets by Anthropic's corporate-legal plugin. The grid counts as attorney work product, so the setting "anyone with the link" must not be the default, and the user is told to share the file deliberately. This rule appears under sharing defaults in the Google Sheets output spec of the tabular-review skill.